Nothing appears in the error logs of a sports-analytics tool, yet every player marker on its 1920x1080 match stills has drifted toward the bottom right. The requests go to a high-resolution-tier Claude model, while the rescaling code was copied from a project that used a standard-tier one.

Rescaling depends on recovering the size of the image Claude processed, and that size comes from the model's resolution tier. Standard-tier limits are a 1568-pixel edge and 1568 visual tokens. High-resolution-tier limits are 2576 pixels and 4784 tokens. A 1920x1080 image is downsized to 1456x819 on the standard tier but fits unchanged on the high-resolution tier, so this code divides by dimensions that are too small.

The wrong tier's limits raise no error. They yield wrong resized dimensions and silently shift every coordinate. Pass the limits that match the model actually called.